People on Claude's individual plans (Free, Pro, and Max) lost one option from the model selector, the menu for choosing a model, on Oct 29, 2026. That option was Claude Haiku 4.5. Its replacement was Claude Haiku 5.5, as Anthropic's changelog entry for that date put it in its title: "Claude Haiku 5.5 replaces Haiku 4.5 in the model selector."